A colleague has sent Fatima, who manages technology for a small firm, a contract-review add-on written by someone in the wider community. She would like to try it in her own setup and have it checked first.

In Anthropic's Claude for Legal repository, she tests a community skill in her environment with:

```
/legal-builder-hub:skill-installer
```

The check comes before installation. The hub runs `/legal-builder-hub:skills-qa` against every skill before installing it. That command scores the skill against the Legal Skill Design Framework, which consists of nine design parameters, three legal failure modes and a trust-surface check. Anything that fails is rejected.

If the skill Fatima received does not pass that scoring, the hub rejects it instead of installing it.